Gabriela owns her company's Claude Enterprise organization, and routine requests pile up on her desk. The finance manager needs to handle billing, the help desk needs to manage users, and the identity engineer needs to work on sign-in settings. She has been tempted to make all three Owners just to clear the queue.

Custom roles on Claude Enterprise, a form of role-based access control (RBAC), fit this case. They let an organization delegate specific admin areas such as billing, user management and identity without granting the Owner role, so each colleague receives only the area they work in. Custom roles also scope feature access by group. If Gabriela scopes features this way, she should confirm that her developer groups are granted Claude Code access.